**Design note: an internal admin service that removes Plugin installation settings**

*Scope.* The service wraps one Claude Plugins API call, Remove Plugin Installation Setting: `DELETE /v1/organizations/plugins/{plugin_id}/installation_settings/{target}`. The call deletes the installation setting that an organization-owned Plugin holds for the whole organization or for one RBAC Group of members. Our organization is on Claude Enterprise, which the Plugins API requires. The design would not carry over to a Claude Platform (Claude Console) organization or to one with HIPAA readiness enabled.

*Credential.* The service authenticates with an Admin API key that has the `write:plugins` scope, which is the credential this endpoint accepts.

*Headers.* The `anthropic-beta: ce-plugins-2026-09-01` header is optional: the endpoint accepts it and does not demand it. We leave it out, which makes `anthropic-version` mandatory on our requests. The service sends `anthropic-version: 2026-10-21`.

*Throughput.* Removals have no allowance of their own. The organization gets 60 requests per minute, shared among all Plugins API requests that create, change, or delete something. Our other jobs that modify Plugins spend the same allowance, so all such requests go through one queue that counts them together.

*Errors.* Besides the general HTTP errors, the endpoint can return HTTP 403 with the code `sandbox_egress_restricted`. The code appears in the response body at `error.details.error_code`, so the service logs that field along with the HTTP status whenever a removal fails.